A freelance developer named Tomás is building a Model Context Protocol (MCP) server for a wealth-management client. He has heard that finance people in the MCP community hold regular calls, and he has drafted an email asking someone to vouch for him so he can listen in. He has held off sending it because he does not know whom to ask.

He can delete the draft. The calls belong to the MCP Financial Services Interest Group (FSIG), the community group where participants discuss shared problems in adopting MCP in financial services. FSIG calls are open, and nobody needs approval either to attend or to contribute. Tomás can show up, listen, and raise his own points without a sponsor. His way in is the `#financial-services-ig` channel on the MCP Contributors Discord.